**Porting my manual loop to the Go tool runner. Do I bring the `pause_turn` branch along?**

*My current loop has this check, with a counter and a re-send after it:*

```go
if resp.StopReason == anthropic.StopReasonPauseTurn {
    // re-send to continue
}
```

Leave it behind. A `pause_turn` stop appears when a server-side tool hits its iteration limit, and in a manual loop your code has to re-send the conversation to continue. The tool runner in Anthropic's Go SDK (`BetaToolRunner`, currently beta) resumes a `pause_turn` by itself, so you write no resume logic for that case.

The branch is still needed in any part of your codebase that keeps calling `client.Messages.New` in a hand-written loop. The automatic resume is a feature of the runner.